**Q: I want to read up on assigning Claude a role, organizing prompts with XML, and chaining prompts together. Will I need to hunt down a separate guide for each?**

No, a single reference covers them. Anthropic's "Prompting best practices" page contains all of the Claude prompting techniques, and your three topics appear there as role prompting, XML structuring, and prompt chaining. The range also takes in clarity, the use of examples, and thinking. Anthropic describes the page as the living reference and recommends starting there, and it includes model-specific tuning guidance for Claude's latest models. Bring clear success criteria, ways to test against them empirically, and a first draft prompt, since Anthropic's prompt engineering guidance assumes you have those.